**Preserved thinking is tied to its own history**

Preserved thinking on the Claude API belongs to the conversation history that produced it. A thinking block can't be moved into a conversation whose history is different. On supported models such as `claude-fable-5-2` and `claude-opus-5-6`, a change to the system prompt, tools, or an earlier message can already invalidate the thinking after it. When work has to continue in a conversation with another history, begin that conversation from a summary and leave the original thinking blocks behind.